An electric-scooter charging network is splitting up its infrastructure repository. The outage channel in Slack should drop out of this repository's control, yet Claude must keep its instructions and memory there.

Terraform's `removed` block does this for a channel in Claude Tag, whose API is in beta and restricted to Claude Enterprise organizations. It goes where the channel's resource block used to be. `from` holds the resource address, and `destroy = false` inside `lifecycle` keeps the channel in Claude Tag:

```hcl
removed {
  from = anthropic_beta_claude_tag_slack_channel.incidents

  lifecycle {
    destroy = false
  }
}
```

The change takes effect at the next `terraform apply`. If any `anthropic_beta_claude_tag_bundle_target` resources attach Claude Tag Bundles to the channel, replace each with a similar `removed` block before applying, because destroying one detaches its Bundle.